**Q: I'm new to Zoom's API. If I want to make a playlist in Zoom Video Management, rename or change it, and later remove it, what do I have to request?**

You request granular OAuth scopes, strings tied to specific API endpoints. For the playlists themselves, the scopes reference in the oauth skill of the partner-built Zoom plugin (`anthropics/knowledge-work-plugins`) gives four endpoints:

- Create a playlist: `video_mgmt:write:playlist`
- List playlists: `video_mgmt:read:list_playlists`
- Update playlist: `video_mgmt:update:playlist`
- Delete playlist: `video_mgmt:delete:playlist`

All four are also listed with an `:admin` suffix, for example `video_mgmt:write:playlist:admin`. Watch the number: create, update and delete use singular `playlist`, while listing uses `list_playlists`.